**Q: Where in Claude do I see which remote MCP servers I've already hooked up?**

Look under "Connectors" in Settings. Open Claude Desktop or Claude in your browser, go to the Settings page, and click "Connectors" in the sidebar. That view displays your currently configured connectors and provides options for adding new ones. Remote MCP (Model Context Protocol) servers, which are hosted on the internet, are connected to Claude as Custom Connectors, so this is where you manage them. Review the list regularly and remove connectors you no longer use to keep your workspace organized and secure.